An admin whose staff reach Claude Code through Claude Enterprise should expect two things when seeking zero data retention (ZDR): some features get disabled, and coverage begins only when Anthropic turns it on for that particular organization. The page `https://code.claude.com/docs/en/zero-data-retention` explains both which features are disabled and how to ask for enablement. What the admin is requesting is a separate offering, ZDR for Claude Code on Claude Enterprise, which still exempts productivity data while metrics logging is on.